**Why Claude Tag knows something from another public channel**

Someone asks Claude a question in one public Slack channel, and the answer draws on a note that was saved during work in a different public channel. With Claude Tag (Claude in Slack, on Team and Enterprise plans) this is intended. Where a memory lands depends on the channel it was made in, and public channels can write to a pool that other channels read. Work that a team prefers to keep out of that pool belongs in a private channel. The pool is called the shared workspace memory.